**Sonnet 4.5 with 1M context on the Max plan**

Sonnet 4.5 with 1M context was being removed from the Max plan, according to the changelog for Claude Code 2.1.49. The removal was in favor of Sonnet 4.6, which the changelog called "our frontier Sonnet 4.6 model" and which now had 1M context. Users were asked to switch in `/model`.